A researcher built a coordinator in Claude Code whose only job is handing work to other helpers, so its `tools` list holds one entry, `Agent`. Deep in a chain of helpers calling helpers, the coordinator fails to start with "Agent would be spawned with zero tools".

The cause is the subagent depth limit. Claude Code withholds the `Agent` tool from a subagent at that limit, so a list with nothing else in it resolves to no tools and the launch is refused. The message reports `Agent` under "matched no tools in this session", not under "not available to subagents".

She can raise the depth limit, or give the agent at least one other tool, such as `Grep`, so that its list no longer resolves to nothing.